**Q: I cloned anthropics/launch-your-agent and found a file called cma-primitives.md. What is it for, and how current is it?**

A: `cma-primitives.md` is an inventory of the features and primitives of Claude Managed Agents (CMA), Anthropic's hosted agent harness. It serves as the design basis for the repository's "launch your agent in ~60 min" skill, the Claude Code skill that helps a technical founder build on CMA. The file was compiled from a full read of the Managed Agents docs at platform.claude.com on 2026-06-14, then refreshed against the live docs and the public release notes on 2026-09-21. It also sets its own order of authority: if anything in it drifts from the live public docs, the live public docs win.